**Didit's Claude plugin only verifies individual people, right? We need to check companies.**

No, it covers companies as well. Didit's listing in the Claude marketplace says that the Didit MCP server, which gives Claude access to Didit's identity and fraud stack, verifies businesses with registry lookups, beneficial owners and officer data. That business verification sits beside the checks for individuals, which use ID checks, biometric liveness and face matching. Companies also appear among the things that the server can screen for AML (anti-money-laundering) and fraud risk, according to the same listing.